**Pre-flight checklist: before attaching a customer-managed key to a Claude workspace**

A customer-managed encryption key (CMEK) is a key that your organization keeps in its own key management service, such as AWS KMS, Google Cloud KMS or Azure Key Vault. Four conditions on the Claude side are worth confirming before the attach. Work through them in order, from the organization down to the workspace.

**1. Is CMEK on for the organization?**
Your Anthropic account team turns it on. Until that happens, the Claude Console has no **Encryption keys** section to show, so make this request early.

**2. Can you see the Encryption keys section?**
Open the Data retention page in the Claude Console and set the dropdown menu at the top to **Organization**. If the section doesn't appear with that selection, two explanations remain: your role doesn't include it, or item 1 isn't done yet.

**3. Does the workspace retain data?**
A key needs a workspace that does. Selecting **Standard data retention** for the workspace prevents two separate problems. One is a missing **Encryption key** setting on the workspace. The other is a refused attach in an organization that uses legacy zero data retention (Legacy ZDR).

**4. Is the workspace free of another key?**
A workspace's key can't be replaced. Attaching a different one to a workspace that already has a key returns this message:

```text
This workspace already has a different external key attached.
```

The way to use a different key is to create a new workspace for it. For the same reason, confirm that you have picked the intended key before you attach it.